**Windows-MCP's UI automation toolset**

Windows-MCP is an open-source MCP server that lets AI agents work with the Windows operating system, and it comes with tools for automating the user interface (UI). Its Claude marketplace listing calls this feature "Rich Toolset for UI Automation". The toolset includes keyboard and mouse control, window management, and the capture of window or UI state.